**Confirmation step of the attack surface analysis**

The attack surface analysis in the Claude Security plugin for Claude Code asks the user to confirm before it starts anything. It does so because a run can take one to two and a half hours and uses many tokens. The question can be answered in advance by a request that accepts the cost, for example: "run an attack surface analysis; I understand it takes long and uses a lot of tokens".